**How do I shut off scheduled tasks for our 3P Claude Desktop users? And what happens to the ones people already made?**

Set `scheduledTasksEnabled` to `false`. Claude Desktop v2.110.0 (2026-09-15) added this setting for third-party (3P) deployments, and it turns off scheduled tasks in both Cowork and Code:

```json
{ "scheduledTasksEnabled": false }
```

Three things follow. The Scheduled page is hidden, existing tasks stop running, and Claude can no longer schedule new work. Note the middle one before you roll it out: the setting does more than block new tasks, so anything your users have already scheduled stops running too.